Cache diagnostics shows where the prefix of a Claude API request diverged from what was cached. Its place in the workflow comes after a cache-invalidating change to an integration, such as a new `effort` value or an edited tool definition. First confirm that prompt cache reads have not dropped. If they have, use cache diagnostics to locate the point of divergence.